Nine tools make up the set Claude gets for working in RingCentral Team Chat. Five of them begin with `manage_`: `manage_adaptive_card`, `manage_chat_item`, `manage_incoming_webhook`, `manage_post` and `manage_team`. The remaining four are `about_ringcentral_mcp_tools`, `find_person`, `read_team_chat` and `send_post`. All nine belong to RingCentral Chat, a Beta plugin available in the Claude marketplace.